API keys can live in environment variables and settings, so a reviewer of a Claude Code mod, a plugin whose code runs inside Claude Code, needs to know what it reads there. `claude plugin validate` lists the variables under `env reads:`, and the calls responsible for such reads are `$.env.get` and `$.settings.read`. Writing carries a different risk: a variable the mod sets reaches Claude Code plus any command or MCP server launched later, and can alter what they run. Those variables appear under `env writes:`, and the call is `$.env.set`.